**`body_mismatch`, `variant_fields_present` and `continuation_only`**

These three `reason` values appear in `usage.fallback_credit`, the outcome of a fallback credit (beta) retry on the Claude API. Each is fixed by editing the retry within the token's 5 minutes.

- `body_mismatch`: a field, message or beta differs from the refused request. Restore it, or leave out the assistant message you added.
- `variant_fields_present`: the fallback model doesn't accept some settings. Remove the fields in `remove_to_redeem`.
- `continuation_only`: server tools ran and the retry didn't continue the response. Add the refused `content`.